Many seconds can separate the start of a Claude API response from its first text or tool call when the model thinks before answering. A developer hoping to close that gap by changing how thinking is shown will find that usable output still waits for the thinking to finish, and the display change may even push the first text later. The gap is the difference between time to first token and time to first visible output.